Two header names that differ only in upper and lower case are treated as one header when a Claude API request is built by the `anthropic` Python SDK 1.x. This holds wherever the names came from: the `ANTHROPIC_CUSTOM_HEADERS` environment variable, `default_headers`, `with_options(default_headers=...)` or `extra_headers`. The behavior is the SDK's case-insensitive header merging, one of the differences between 0.x and 1.x, and most upgrading code keeps working with it untouched.